**`OfUserCustomToolResult` with `Events.Send` (Go SDK, Claude Managed Agents, beta)**

`OfUserCustomToolResult` is the variant of `anthropic.BetaManagedAgentsEventParamsUnion` that carries the result of a custom tool, one that your application runs. Passing it in the `Events` slice of `client.Beta.Sessions.Events.Send` delivers that result to the session. The variant holds a pointer to params with `CustomToolUseID` and `Content`. A denied call must never be answered this way.

```go
_, err = client.Beta.Sessions.Events.Send(ctx, session.ID, anthropic.BetaSessionEventSendParams{
    Events: []anthropic.BetaManagedAgentsEventParamsUnion{{
        OfUserCustomToolResult: &anthropic.BetaManagedAgentsUserCustomToolResultEventParams{
            CustomToolUseID: "sevt_abc123",
            Content: []anthropic.BetaManagedAgentsUserCustomToolResultEventParamsContentUnion{{
                OfText: &anthropic.BetaManagedAgentsTextBlockParam{Text: "All 42 tests passed."},
            }},
        },
    }},
})
if err != nil {
    panic(err)
}
```